`sandbox.network.allowLocalBinding` is the Claude Code setting to change on macOS when a command in the Bash sandbox can't reach a server on localhost. Set it to `true`. Its effect is broad: every localhost port becomes open to sandboxed commands, not only the port of the server you wanted. This fix is the macOS one; on Linux and WSL2, the command needs a pattern in `sandbox.excludedCommands` instead.